An online pottery shop runs an agent on the Claude API that can reprice items, adjust stock counts and issue refunds. Its developer saved thirty real conversations and is about to rerun them at different reasoning depths to look for savings. The tools still point at the live store.

Replaying those requests in an effort sweep, which repeats a sample at each `output_config.effort` level, can execute the tools again and change real state. Thirty conversations at three levels could mean repeated refunds and wrong stock numbers. Before any run, he either stubs the mutating tools so that they change nothing, or aims the replay at a scratch copy of the store. If neither can be arranged, he sweeps only the requests that are safe to replay, such as read-only product questions, and says in the results that the sample was limited. No sweep is worth a production mutation.